**Should I keep the "compaction" block that came back in a response?**

*A long conversation with Claude over the beta Messages API returned a content block I hadn't seen before, with type `compaction`. My code only stores text blocks. Can I throw this one away?*

Keep it. A block with `type: "compaction"` holds a summary of previous context in its `content` field. The Messages API handles multi-turn conversations statelessly, which means that you supply the prior turns in `messages` on each call. Callers should round-trip compaction blocks, copying them from responses into subsequent requests, to maintain context across compaction boundaries.

Change your storage code so that it saves the compaction block along with the text, and include that block in `messages` the next time you call POST `/v1/messages`.